"I mounted the volume, so why does it keep asking me the welcome questions?" Mei, a data engineer, had added persistent storage at `~/.claude` to her dev container, yet Claude Code repeated its first-launch setup after every rebuild.

The thing to check is whether `containerEnv` in `devcontainer.json` sets `CLAUDE_CONFIG_DIR` to the volume's mount path. Claude Code records that setup was completed in `~/.claude.json`, a file that sits outside the `~/.claude` directory. Without the variable, that file stays in the container's home directory and is discarded on rebuild, taking the record with it.

Mei's `remoteUser` is `node` and her volume is mounted at `/home/node/.claude`, so she adds:

```json
"containerEnv": {
  "CLAUDE_CONFIG_DIR": "/home/node/.claude"
}
```

Claude Code then writes `.claude.json` inside the volume. Another `remoteUser` would need its own home directory in the path.